A chat program prints Claude's reply live and afterwards needs the whole message for its conversation history. If it streams through `client.messages.create(stream=True)` in the Anthropic Python SDK, it receives only raw events, and the SDK does not put the complete message together. The call that covers both needs is `client.messages.stream()`, the recommended helper for Claude API streaming in Python. Its stream object provides `text_stream` for the live text and `get_final_message()` for the accumulated message.